**Worked example: checking a research assistant's features against Claude in Amazon Bedrock**

A developer has sketched a research assistant and wants to run it on Claude in Amazon Bedrock, the AWS-managed service that serves Claude on the `bedrock-mantle` endpoint. The sketch has six requirements, and each one gets a verdict before any code is written.

| Requirement | Feature needed | On `bedrock-mantle` |
| --- | --- | --- |
| Send prompts and read replies | Messages API at `/anthropic/v1/messages` | Supported |
| Reuse a long system prompt | Prompt caching | Supported |
| Cite passages and return structured results | Citations, structured outputs | Supported |
| Keep notes and edit drafts | Memory tool, Text editor tool | Supported |
| Look things up online | Web search, web fetch | Not available |
| Point at a PDF by link | URL source for documents | Not available |

Four requirements pass as written. Thinking is supported too, and so is Resumable Messages, although that feature is in beta.

The two failures belong to wider gaps. Web search and web fetch are server-side tools, a group that also contains code execution and advisor, and the endpoint offers none of the four. Tool use in general does work, including the Bash tool, the Browser use tool and the Computer use tool. For input, URL sources are unavailable for images as well as documents, and the Files API is missing too, so it can't replace the link.

If the developer later adds a seventh requirement, the way to check it is to find the feature in the Features overview and read the Availability section on its page. The name to look for there is "Amazon Bedrock", which is how those sections refer to `bedrock-mantle`.